**Do failed eval attempts count toward spend?**

*I total my Claude eval's cost from scored rows only. Errored attempts produced no grade, so I leave them out. Fair?*

That undercounts. An attempt can fail after the Claude API call has completed, for example when the grader crashes, and that call was billed. Billed-but-failed spend is still spend.

When you log such an attempt to the errors sidecar (`errors.jsonl`, the file for attempts with no scorable output), put the attempt's `model` and `usage` on the error row whenever the call completed. Then include that usage in any spend accounting, together with the usage from the scored rows in `results.jsonl`.